**Are the subtitles worth another few minutes of risk?**

A film festival's programming tool uses self-hosted Claude Managed Agents to draft subtitle files. One session has ended, its sandbox looks compromised, and the drafts exist only in that session's files. The developer wants both the drafts and a dead sandbox.

She has to weigh one against the other before she stops the sandbox by hand. Because the session has ended, the stop can delete its files, so any copy of the session's files has to happen first. The sandbox's code runs while she copies, and compromised code can keep using the sandbox's network access.

A further cost comes with the manual stop: it loses memory edits that the worker hasn't uploaded. Here the drafts can be generated again, so she skips the copy, pauses the session's own agent so that a new sandbox can't repeat the tool call, and stops the sandbox.